Work that repeats often, invites mistakes, or depends on specialized knowledge is what an organization looks for when deciding where to give Claude a Skill. Finding such workflows, linking them to roles, and picking the candidates make up the planning step of the Agent Skills lifecycle. Five more steps follow it in order: create and review, test, deploy, monitor, and finally iterate or deprecate.